# Questions from a new Enterprise member about Claude Code scheduled tasks

**A colleague mentioned "routines." Is that a separate feature?**
No. Routines is the former name of cloud scheduled tasks in Claude Code, which are in research preview even on Enterprise plans. A task is a stored configuration made of a prompt, at least one repository, and a set of connectors, assembled once and then run automatically. The old name hasn't disappeared everywhere.

**Where do I set one up?**
Go to claude.ai/code/routines, or run `/schedule` in the Claude Code CLI. Besides Enterprise, the feature comes with Pro, Max, Ultra, and Team plans.

**My organization uses custom roles. Does that affect me?**
It does if your access is managed through them. In that case one of the requirements is a role that carries the scheduled tasks permission. An Owner grants it in the **Remote sessions** section of a role, at **Organization settings > Roles**.

**Is there an organization-wide requirement too?**
Yes. On Team and Enterprise plans, the scheduled tasks toggle at **Organization settings > Capabilities > Remote sessions** has to be on.

**We already use scheduled tasks in claude.ai chat and Claude Cowork. Could the Owner have used that toggle to block only the Claude Code kind?**
The toggle doesn't work that way. Those chat and Cowork tasks are generally available on Enterprise plans with Chat and Cowork unified turned on, and they rely on the same single toggle as the preview tasks in Claude Code. It can't permit one kind while blocking the other. If the Claude Code feature is unavailable to you while the toggle is on, and your access comes from a custom role, ask the Owner to check that role for the scheduled tasks permission.